The content rewrite guide in the seo-ai-visibility skill, part of Anthropic's small-business plugin, lays out a web page in four parts. First, answer the question in the first two sentences. Second, give the specifics: prices, timelines, what is included, what is not, and where the business works. Third, add the context: why it matters, how the work is done and what to expect. Fourth, finish with one clear next step, such as call, book or ask.